Field surveyors at a land management office report that the mapping tools work in Claude Desktop at headquarters but fail on the road. Their administrator, Beth, starts drafting a request asking Anthropic to allow the server's address.

That request is unnecessary. In Claude for Government, the mapping service is set up as a connector, a link between Claude and a Model Context Protocol (MCP) server. Claude Desktop connects to that server directly from each member's device. The server must be reachable from those devices, and if it uses OAuth sign-in, its sign-in provider must be reachable from them too. Administrators do not need to ask Anthropic to allow either address. Beth instead checks whether a surveyor's laptop can reach the server's address and the sign-in provider's address from where the surveyor works, and takes any gap to her network team.